Priya, a backend developer at a logistics firm, has been working through lessons on using AI in her daily build work. She keeps wondering whether there is any checkpoint at the end, or whether she should write her own flashcards to find out how much stuck. Her lessons belong to AI Fluency for Builders, a course on Claude Academy, and that course ends with a final course quiz.

The quiz is the built-in check she is looking for. It has 8 questions that revisit the material of the course, and a score of 80% or higher passes. Priya's path is to finish the course content and then take the course quiz at the end of AI Fluency for Builders. Passing it adds a completion badge to her account.